A lawyer who asks for a vendor contract review before setting up a practice profile in Anthropic's Commercial Counsel plugin is meant to be offered a choice. One route is to configure the profile with `/commercial-legal:cold-start-interview`, put at 2 minutes in the prompt's wording. The other is to answer "provisional" and accept generic defaults, in which case all output bears the tag `[PROVISIONAL — configure your profile for tailored output]`. This prompt, shown when the profile is absent or has unfilled placeholders, comes from the vendor-agreement-review skill.